An organization's own AWS KMS key can encrypt a Workspace's stored data on Claude Platform on AWS if it is a single-Region key and its Region matches the Workspace's Region. A key held in a different AWS account from the Workspace can be attached only through an update to an active Workspace. The key is identified by its ARN, which goes in the write-once `external_key_id` field of Update Workspace, for organizations with customer-managed encryption keys (CMEK) enabled.